**`draining`: bucket and access both stay**

`draining` marks a customer-owned Amazon S3 bucket that a Claude workspace once used for Enterprise Frontier Safeguards (EFS, beta) and that no workspace uses now. While a bucket is in this status, leave the bucket and Anthropic's access to it in place. The point of release is when the delete of the External Storage, Anthropic's record of the bucket, has finished. If your organization is unable to delete that record, speak with your Anthropic account team before you take Anthropic's access away.